Sending a trial request just to learn who owns a token can launch a real run. That risk applies to any token that code in a Claude Managed Agents (beta) `limited` sandbox sends to a `/v1/claude_code/routines/` URL. Find the owner without a request: ask whoever owns the routine, or switch to the claude.ai organization that owns it and look up the Organization ID under claude.ai > Settings > Account. Listing that organization as trusted doesn't change the classification, and the token is still treated as another organization's key. Such a credential is a Claude Code routine token.